**Q: My FASTQ files are already on disk. Am I right that I can skip the data acquisition step of the nextflow-development skill?**

That's correct. In the `nextflow-development` skill of Anthropic's Bio-Research plugin, Step 0 exists only for public datasets from GEO/SRA and is skipped when the user has local FASTQ files.

For a public study, the step uses three subcommands of `scripts/sra_geo_fetch.py`, shown here with the accession GSE110004:

```bash
# 1. Get study info
python scripts/sra_geo_fetch.py info GSE110004

# 2. Download (interactive mode)
python scripts/sra_geo_fetch.py download GSE110004 -o ./fastq -i

# 3. Generate samplesheet
python scripts/sra_geo_fetch.py samplesheet GSE110004 --fastq-dir ./fastq -o samplesheet.csv
```

The first retrieves study information, the second downloads interactively into `./fastq`, and the third builds `samplesheet.csv` from that directory.